**Q: My coding agent on Claude Opus 4.1 rolls back file changes with the text editor tool's `undo_edit`. Can that code come along to Claude Fable 5.2?**

Take it out. When migrating from Claude Opus 4.1 or earlier to Claude Fable 5.2, remove any code that uses the text editor's `undo_edit` command. Move to the latest version of the text editor tool, and name it `str_replace_based_edit_tool` in your Messages API requests.

Move the code execution and computer use tools to their latest versions too. For computer use, Claude Fable 5.2 returns a 400 error for `computer_20251124` everywhere except Amazon Bedrock. On those other platforms, declare `computer_toolset_20260801` and update your agent loop for the toolset.